**Picking a cloud for Claude in GitHub workflows**

Existing Claude model access decides which cloud to use for Claude in a GitHub workflow. An organization with access on Amazon Bedrock should use Bedrock, one with access on Google Cloud's Agent Platform should use that, and one with a Claude deployment on Microsoft Foundry should use Foundry. These are the three providers that the Claude Code GitHub Action supports. Apart from the configuration done inside the cloud account, the setup steps are the same whichever provider is chosen.